**When the listing test of connector sign-up fails**

Sign-up from your connector, a beta feature in which Claude offers **Continue with Claude** to people who add your connector, is tested from the live listing after Anthropic turns it on. If that test fails, ask Anthropic support to turn off the dialog box while you fix the cause. Running the test again as a new user takes three cleanup actions: remove the connector from Claude, delete the test account in your product, and log out.